**Q: How does the clinical-trial-protocol skill handle heart monitoring? I need to know about both ECGs and pump function.**

Anthropic's clinical-trial-protocol skill includes each only if required. When an electrocardiogram is required, it calls for a 12-lead ECG and a specified formula for QTc, the corrected QT interval: Fridericia or Bazett. The protocol must define a threshold for concern about QTc prolongation; the skill gives QTc >480 ms or an increase >60 ms from baseline as an example. When cardiac assessments are required, it calls for an echocardiogram or MUGA scan measuring left ventricular ejection fraction (LVEF), and the protocol defines an LVEF decline threshold for dose modification or discontinuation.